Rewrites that nobody at Cursor could justify spending weeks on came off the shelf once a model could carry enough of the skeleton, according to Anthropic's July 2026 profile of engineer Nate Schmidt. His way of working with colleagues also shifted: an agent now reviews a teammate's recent commits and flags conflicts before he edits shared code, so neither person has to stop and check in. Schmidt said the model "lowers the activation energy" for such tasks and lets the team seek a global rather than local optimum. That model is Claude Fable 5.